`external_key.recovered` is the follow-up to `external_key.failed` in Claude Platform organization webhooks (beta). Anthropic sends it when a customer-managed encryption key that was reported as failing works again the next time Anthropic uses it. If each workspace on the key gets about one Messages API request a minute, the event usually comes about 30 minutes after the key works again, and lighter traffic makes it slower. If no request uses the key within about a day of the last refusal, Anthropic stops waiting for a success and the event might not arrive.